**Where's the plugin browser? I don't see "Add plugins."**

Claude Desktop, Code tab. A guide said to click **Add plugins**, but my menu looks different.

**Answer:** The menu entry varies, so follow whichever one you see. Start in a local session or an SSH session and click **+** next to the prompt box. From there:

1. If the menu shows **Add plugins**, select it.
2. If it shows **Plugins** instead, select that and then **Browse plugins**.
3. If **Browse plugins** is missing, select **Manage plugins**.

Any of these routes takes you to the plugin browser, where you can install plugins, the reusable packages that extend Claude Code, without opening a terminal. These steps don't apply in a WSL session, since plugins aren't available there.